**Q: My understanding is that for "What's the status of..." questions, the Enterprise Search plugin trusts the task tracker over chat. Is that right?**

Yes. For status queries, the source-management skill in Anthropic's Enterprise Search plugin ranks the task tracker first and labels it the authoritative status. The skill refers to that category with the placeholder ~~project tracker. Chat comes second for real-time discussion, cloud storage third for status docs and reports, email fourth for status update emails, and the wiki fifth for project pages. The ranking is meant for weighting results: the skill tells Claude not to use it as a reason to skip any of these sources.